**Search, attachments, and drafts failing in Outlook on the web**

When the Claude for Outlook add-in, running in Outlook on the web, cannot search, cannot read an attachment, or cannot edit an open draft, look at the browser's version number. Version 137 and anything earlier may cause these failures in Chrome and Microsoft Edge. The remedy is installing the latest browser version, followed by a browser restart. If updating is out of your hands, your IT administrator is the one to ask.